An engineering manager is asked by his director what actually sits behind the link between Claude and the company's Jira and Confluence, and whether it only reads content or can also produce new work.

The Atlassian connector for Claude is Atlassian's Rovo MCP Server. Its Claude marketplace listing describes the server as enabling "secure, permission-aware access to Jira, Confluence, Loom, Bitbucket and more." Permission-aware here means that every action runs with the user's existing Atlassian permissions. On the second question, the listing names three kinds of work the server supports: summarization, creation and multi-step actions. So the manager can report that it goes beyond reading, and the tool list reflects this with entries such as createJiraIssue and createConfluenceContent. He should add one condition: the organization admin's Rovo MCP server settings control which read, write and delete operations are available.